`cache_control` is the field that opts a Claude Messages API request into prompt caching, the feature that reuses a recently processed prompt prefix. A developer can set the field at the top level of the request or attach it to individual content blocks. Managed Agents, another Claude Platform product, works differently: caching there is always on, entries have a 5-minute lifetime by default, and the session's usage shows both cache reads and cache writes.